# Comparison: Which Suffixes Zoom Rooms and Zoom Scheduler Scopes Carry

A granular OAuth scope in Zoom's API is a colon-separated string such as `zoom_rooms:write:tag:admin`, and its last part may be a suffix, `:admin` or `:master`. The `granular-scopes.md` reference in the Zoom plugin for Claude (from Anthropic's knowledge-work-plugins repository) shows that the available suffixes differ from one endpoint group to the next.

| Endpoint group | No suffix | `:admin` | `:master` |
|---|---|---|---|
| Zoom Rooms Devices | Not listed | Both endpoints | One endpoint |
| Zoom Rooms Location | Not listed | Every endpoint | Every endpoint |
| Zoom Rooms Tags | Not listed | Every endpoint | Not listed |
| Zoom Scheduler | Every endpoint | Every endpoint | Not listed |

**Devices are mixed.** "Change Zoom Rooms app version" is listed with `zoom_rooms:update:device_app_version:admin` and `zoom_rooms:update:device_app_version:master`. "Delete a Zoom Room user device" has only `zoom_rooms:delete:device:admin`.

**Locations always come in pairs.** Any Zoom Rooms Location endpoint has an `:admin` form and a `:master` form of its `zoom_rooms:` scope.

**Tags stop at `:admin`.** Listing all tags uses `zoom_rooms:read:list_tags:admin`, creating one uses `zoom_rooms:write:tag:admin`, editing uses `zoom_rooms:update:tag:admin`, and deleting uses `zoom_rooms:delete:tag:admin`.

**Scheduler follows another pattern.** Its scopes begin with `scheduler:`, and each endpoint pairs a bare scope with an `:admin` variant. "Report analytics" is listed with `scheduler:read:analytics` and `scheduler:read:analytics:admin`. The Routing Forms endpoint "get routing response" is listed with `scheduler:read:routing` and `scheduler:read:routing:admin`.